**Q: I'm used to chaining skills on one line in Claude Code. Will `/code-review /fix-issue 123` review my code and then run my fix-issue skill?**

It won't. Without the `ultra` argument, Claude Code reads everything left after the effort level and flags of `/code-review` as the review target, even when that text starts with another command name. So this line:

```text
/code-review /fix-issue 123
```

runs a review with `/fix-issue 123` as the target text, and `/fix-issue` isn't loaded as a second stacked skill. A target is meant to be a pull request number, branch name, file path or Git revision range. If your goal is to have the review's own findings applied to your working tree, use the `--fix` flag.